Cloud environments and self-hosted sandboxes are the two deployment options for an agent's tools in Claude Managed Agents (beta), and they differ in who does the security work. With a cloud environment, Anthropic secures the sandbox. With a self-hosted sandbox, you secure it, and that duty covers both isolation and hardening. Pick cloud by default. The one reason to choose self-hosting is a requirement that the agent's tools run on infrastructure you control.